**New to compaction. Who decides when it happens, and will my users sit waiting while it runs?**

You decide, and the request can run in the background. On-demand compaction reached the Messages API on the Claude API on September 14, 2026, in beta with the `compact-2026-09-04` header. Compaction here means asking the API to summarize messages you send into a signed `compaction` block, which you then send first in place of those messages. You can also keep recent turns word for word after the summary, so the latest exchanges stay exactly as written. On models with preserved thinking, where thinking blocks carry across turns, the thinking in those kept turns can stay valid.